**Q: Need a file ID for something that lives on an MCP server as a resource. Python, Anthropic SDK. Shortest path?**

Read the resource through your own Model Context Protocol (MCP) client, convert it with `mcp_resource_to_file`, and upload the result with `client.files.upload`. The ID is on the returned object as `uploaded.id`.

```python
from anthropic.lib.tools.mcp import mcp_resource_to_file

file_resource = await mcp_client.read_resource(uri="file:///path/to/data.json")
uploaded = await client.files.upload(file=mcp_resource_to_file(file_resource))
print(uploaded.id)
```

`client` is an `AsyncAnthropic` instance and `mcp_client` is an initialized MCP `ClientSession`. The helper's job is to turn an MCP resource into a file object for upload. Its sibling, `mcp_resource_to_content`, makes a content block for a message instead. Both come with `pip install "anthropic[mcp]"`, which requires Python 3.10 or later.